**Q: I'm thinking of cancelling my Max plan next week. Do I lose the API credits already sitting in my Console account?**

No. Max, Ultra, and Team plans come with monthly API credits for the Claude Platform, deposited into a linked Claude Console organization. Cancelling cuts off future deposits, but whatever has already landed stays usable until its expiry date. Dropping to an ineligible plan (Free, Pro, and Enterprise don't qualify) has the same effect, and so does a refund.

Plan around the expiry, because unused monthly credits don't roll over and expire at the end of the billing cycle. The **Billing** page in the Claude Console shows each credit's amount and expiry date, so check there to see how long you have.